`cc-plugin-easel`, the charts mod built into Claude Code, is on only in sessions that meet its requirements. (A mod is a plugin of event handlers that runs inside Claude Code.) When a search for the name in `/plugin` finds no match, check requirements such as these:

* Sign-in: a claude.ai subscription.
* Version: Claude Code v2.1.321 or later, or v2.1.326 or later for Team and Enterprise.
* Platform: macOS, or Linux outside WSL.

Make sure you searched the right tab: **Built-in**, or **Installed** before v2.1.333.